**Getting a 400 error for every failed prefix check**

Claude Fable 5.1, Claude Opus 5.5, Claude Sonnet 5.5, and Claude Haiku 5.5 might return no error when a thinking block fails the prefix check, which happens when the content before the block has changed. A developer who wants each failure rejected, with a 400 error naming the first invalid block, can ask the Claude API for that on every request. Send the beta header `thinking-binding-controls-2026-08-01` and include this field:

```json
{
  "thinking": {
    "type": "adaptive",
    "block_binding": {"prefix_mismatch_behavior": "error"}
  }
}
```

The value that produces the rejection is `"error"`.